The ncr-writeup skill of Anthropic's Claude for Manufacturing plugin pairs each type of requirement with a home and a locator, meaning the exact position inside the document. A customer drawing lives in the M365 document library and needs the page, view or datum, and the feature. An internal specification lives in M365 controlled documents and needs a section number. A standard clause comes from the standards the plant is certified to, captured in `## Plant context`, and needs a clause number, for example AS9100 8.5.1. A customer purchase-order requirement lives in the ERP or the PO document and needs the flowed-down line.